To pick the right string for Claude Fable 5, ask first whether the platform is a Bedrock one. If it is not, as with Claude Platform on AWS, the Claude API, Microsoft Foundry or either Google Cloud offering (Google managed or Anthropic managed), no prefix is needed:

```
claude-fable-5
```

If it is Amazon Bedrock, the ID gains `anthropic.` at the front and reads `anthropic.claude-fable-5`. On Amazon Bedrock (bedrock-runtime), `global.` is added as well, which gives `global.anthropic.claude-fable-5`.